**Q: I came across a road trip planner in Anthropic's quickstarts. What is it supposed to teach me?**

The road trip planner lives at `managed-agents/roadtrip-planner` in the anthropics/claude-quickstarts GitHub repository. It is a Next.js chat built directly on a Claude Managed Agents session, and its agent plans road trips around any US national park. Managed Agents are agents Anthropic runs for you, with server-side sessions, sandboxed tools and an event stream your app consumes.

The app shows four API features on one screen:

1. Streaming a turn live with `event_deltas`.
2. Injecting vault credentials at a specific request location with `injection_location`.
3. Overriding agent settings per session with `agent_with_overrides`.
4. Having a second agent review the plan through a `multiagent` coordinator.